# Code review: size guards for MCP elicitation in Claude chat

This Python module belongs to a remote Model Context Protocol (MCP) server on specification version 2026-07-28. The server uses elicitation, meaning it returns an `input_required` result that asks the person for input through a form or a link. The constants, named by the author, cap what it sends to Claude chat conversations.

```python
MAX_REQUESTS_PER_RESULT = 6
MAX_FORM_FIELDS = 80
MAX_MESSAGE_CHARS = 10_000
MAX_LINK_BYTES = 16 * 1024
MAX_RESULT_BYTES = 64 * 1024  # excludes requestState
```

**`MAX_REQUESTS_PER_RESULT`:** Lower this to four. With more requests in one result, Claude can cancel the extras or reject the result.

**`MAX_FORM_FIELDS`:** The chat limit is 64. A larger form can be refused, or Claude can drop the surplus fields, which leaves the server without answers it expected.

**`MAX_MESSAGE_CHARS`:** Use 4,000. Claude can cut whatever follows. The `message` also appears as one paragraph of plain text, so headings and lists won't display as such.

**`MAX_LINK_BYTES`:** A link may be up to 8 KiB long. Claude refuses a longer one, and when a link is refused in chat, the person can decline but can't continue.

**`MAX_RESULT_BYTES`:** Both the number and the comment are wrong. One result has to stay under 32 KiB, and `requestState` counts toward that size. An oversized result can be canceled without being shown, or the tool call can fail.

Revised version:

```python
MAX_REQUESTS_PER_RESULT = 4
MAX_FORM_FIELDS = 64
MAX_MESSAGE_CHARS = 4_000
MAX_LINK_BYTES = 8 * 1024
RESULT_BYTES_LIMIT = 32 * 1024  # stay under this, requestState included
```

The guard for the last constant should test that the result is strictly smaller than the limit, since the rule is "under 32 KiB".